**Q: A colleague told me caching in the Claude API is a chat thing, only useful for ongoing conversations. My app sends standalone questions about one big document. Am I out of luck?**

Your colleague has half the picture. Prompt caching, which stores and reuses context within a prompt, works in a single turn and across a multi-turn conversation. The Claude Cookbook tutorial from August 14, 2024 covers both modes with `claude-sonnet-4-5`. Its single-turn example is very close to your app: one user message containing a whole book marked with `cache_control`, followed by a question. The first such request creates the cache entry, and a later request with the same cached content reads from it, with no conversation history involved.